**Managed Agents workflow run went idle. Is it finished?**

No, idle means paused. In Claude Managed Agents (beta), with dynamic workflows turned on for the agent, `workflow_run.status_idle` tells you that a workflow run was paused, for example on reaching the session's budget. Don't count on it for every pause: one that follows an interrupt might not send the event.

Completion has its own event, `workflow_run.status_ended`. That one includes a `result`, and the `type` inside it says how the run ended. In C# and Go these are `Result` and `Type`. Both events include `workflow_run_id`, so you can tell which run paused or ended.